A vendor manager at a hotel group reads a supplier's confidentiality agreement and sees almost no exceptions to the duty of secrecy. His company has never written down which exceptions it insists on, so he wonders what a screening would demand.

The triage-nda skill, in the Legal plugin of Anthropic's knowledge-work-plugins repository, calls these exceptions carveouts. When an organization has configured no playbook of its own screening criteria for non-disclosure agreements, the skill tells Claude to apply market-standard defaults and to note clearly that it is doing so.

Those defaults require four standard carveouts. They cover information that is independently developed, information that is publicly available, information rightfully received from a third party, and disclosure required by law.

He runs `/triage-nda` on the supplier's document and has a qualified legal professional review the analysis before relying on it.